# Worked example: a team checklist as a Claude Code Action review

Suppose a team wants pull requests reviewed against its own criteria. The "Custom PR Review Checklist" workflow in the Claude Code Action solutions guide handles this by placing a structured Markdown checklist in the `prompt` input. Claude Code Action is the GitHub action that runs Claude Code on pull requests and issues. The workflow below is shortened to one sample item per heading.

```yaml
name: PR Review Checklist
on:
  pull_request:
    types: [opened, synchronize]

jobs:
  checklist-review:
    runs-on: ubuntu-latest
    permissions:
      contents: read
      pull-requests: write
      id-token: write
    steps:
      - uses: actions/checkout@v6
        with:
          fetch-depth: 1

      - uses: anthropics/claude-code-action@v1
        with:
          anthropic_api_key: ${{ secrets.ANTHROPIC_API_KEY }}
          prompt: |
            REPO: ${{ github.repository }}
            PR NUMBER: ${{ github.event.pull_request.number }}

            Review this PR against our team checklist:

            ## Code Quality
            - [ ] Code follows our style guide

            ## Testing
            - [ ] Unit tests for new functions

            ## Documentation
            - [ ] README updated if needed

            ## Security
            - [ ] No hardcoded credentials

            For each item, check if it's satisfied and comment on any that need attention.
            Post a summary comment with checklist results.

          claude_args: |
            --allowedTools "mcp__github_inline_comment__create_inline_comment,Bash(gh pr comment:*)"
```

The workflow triggers when a pull request is opened and on `synchronize`, meaning new commits. Its runner, its three permissions, the `actions/checkout@v6` step at `fetch-depth: 1` and the `anthropics/claude-code-action@v1` step with the `ANTHROPIC_API_KEY` secret are identical to those in the guide's external contributor review example.

Four headings organize the sample checklist: Code Quality, Testing, Documentation and Security. The checklist is meant to carry team-specific criteria. The last two prompt lines define the task, which is to check every item, comment where attention is needed and post a summary comment of the results. The `--allowedTools` list permits two tools, the inline comment tool and `gh pr comment`.